**I'm new to this. Our test Mac is configured only through Claude Desktop's local configuration file, and I left `allowedEgressHosts` out. Does leaving it empty mean Code sessions get the strictest sandbox by default?**

Don't count on that. When the local configuration file is the only Claude Desktop configuration on a device, omitting `allowedEgressHosts` can leave both Code session sandboxes off: the network one and the filesystem one. The same can happen if you do set `allowedEgressHosts` but every entry in it is an object.

The condition matters here: this applies to a device whose sole configuration is that local file. If both sandboxes end up off, shell commands run unsandboxed and can change files outside `allowedWorkspaceFolders` and read files outside the working directories.